**Unit testing plain logic inside a mod**

Some code in a Claude Code mod is just plain functions, for instance the rules of a game the mod implements. Checking that logic doesn't require firing events or using the test kit in `claude-code/testing`. You can unit test those functions directly, because a mod test file (a file whose name ends in `.test.ts`) is allowed to import files from the mod itself as well as `.ts` helper files that sit beside it.